**Q: I'm a freelance illustrator and I feel pressured to use AI, but I don't want my portfolio to lose its personality. Does Anthropic have any training for people like me?**

Yes. Claude Academy offers a course called "AI Fluency for creative work", built for creative professionals. Its goal is to help you develop AI fluency so that your choices about AI are intentional and come from analysis of your own practice. Your worry about personality is part of the course's stated purpose: it teaches you to make those decisions while protecting the things that make your work yours.